**Where judgment-based steps and knowledge go in Claude Code**

A debugging playbook, an API style guide, and a checklist you call up with `/release` share a trait: they are either knowledge or steps whose application Claude has to work out for the situation. The same goes for multi-step tasks and any workflow that requires reasoning. A hook, which runs at a lifecycle event with no decision by Claude, is meant for actions that need no thinking. Claude Code's feature for content that Claude reads and interprets is the skill.